During a cleanup, a developer on a pub quiz generator finds a field that looks dead. The agent runs on Managed Agents, its tool returns encyclopedia-style passages, and each passage carries a switch for attribution that never changes anything visible in the replies. Deleting it seems safe.

It has to stay. The passages are `search_result` content blocks, and Managed Agents requires the `citations` field on every one of them, with `enabled` set to `true`:

```json
{
  "type": "search_result",
  "source": "facts/rivers",
  "title": "Longest Rivers",
  "content": [{ "type": "text", "text": "The Danube flows into the Black Sea." }],
  "citations": { "enabled": true }
}
```

The quiet output is expected too: `agent.message` events contain no citations even when the field is set correctly. The Messages API treats the field differently. There, citations are disabled by default, and enabling them attaches citation references to the response's text blocks.